`redirectPort` and `redirectHost` in the `inferenceIdpOidc` object of Claude Desktop on 3P (since version 2.7032.0) shape the loopback address for the sign-in redirect. `redirectPort` is an integer that fixes the port; when unset, the app uses a free port each time. It stays unset for Microsoft Entra ID, which accepts any loopback port. It is set for a provider that requires an exact port match, such as Okta, where `http://127.0.0.1:<port>/callback` is registered. `redirectHost` is `127.0.0.1` or `localhost`, and `localhost` is used only if the provider's registered redirect URI specifies it, as in `http://localhost:<port>/callback`.